# The life of a desktop extension in the Compliance API activity feed

The Compliance API endpoint `GET /v1/compliance/activities` lists activities for the authenticated tenant, and seven of its activity types describe desktop extensions. All seven name the extension in `extension_id`, which holds its DXT extension ID.

**Arrival.** An upload produces `desktop_extension_uploaded`. An admin can upload an extension globally, or an org owner can upload one scoped to the organization, and the same type covers both cases. The record includes `version`, which is the version string taken from the extension's manifest, and it may include an `attestations` array.

**New versions.** When an extension that an organization already owns receives a new version, the feed uses a separate type, `desktop_extension_version_uploaded`. Besides `extension_id`, it has `version` and an optional `attestations` array.

**Two lists with different reach.** The allowlist belongs to an organization. Adding an extension to it is recorded as `desktop_extension_allowlisted`, and taking it off again as `desktop_extension_removed_from_allowlist`. The blocklist is global. An addition appears as `desktop_extension_blocklisted`, and a removal as `desktop_extension_unblocked`. The names of the two reversals follow different patterns, so a filter has to spell each one exactly.

**Deletion.** The type `desktop_extension_deleted` mirrors the upload in scope: the deletion is either global, done by an admin, or org-scoped, done by an org owner. Its optional `version` field tells a partial deletion from a complete one. A string names the specific version that was deleted, while null is the value when all versions were deleted.

| Stage | Activity type | Scope |
|---|---|---|
| Upload | `desktop_extension_uploaded` | global or organization |
| New version | `desktop_extension_version_uploaded` | existing org-owned extension |
| Allowlist | `desktop_extension_allowlisted`, `desktop_extension_removed_from_allowlist` | organization |
| Blocklist | `desktop_extension_blocklisted`, `desktop_extension_unblocked` | global |
| Deletion | `desktop_extension_deleted` | global or organization |